At a travel agency, a developer puts the current time at the top of the instructions for a Claude booking assistant and rewrites those instructions whenever a promotion changes. His input costs stay high. Both habits break Claude's prompt cache, which reuses processed input only when a request starts with the same prefix. Anthropic's advice is to lay out the request so the stable part stays stable: static context, meaning tool definitions and the system prompt, goes first, and the growing conversation goes behind it. Volatile values such as a dynamic timestamp or ID stay out of the prefix, because they can change across model calls. For the promotions, Claude Platform lets him add a system instruction as a message mid-conversation instead of editing the system prompt, which preserves the cache.